**Q: A teammate says upgrading from Claude Sonnet 5 to Claude Sonnet 5.5 means rewriting every prompt, while the config can stay as is. True?**

Your teammate has it backwards. Prompts written for Claude Sonnet 5 should perform well on Claude Sonnet 5.5 without changes, and the prompting patterns for the older model remain a reasonable starting point.

The setting that needs fresh attention is effort, the main control for how much the model thinks, and with it quality, latency, and cost. Claude Sonnet 5.5 has recalibrated levels, so a given level doesn't produce the amount of thinking that it produced on Claude Sonnet 5. Don't copy the old value across. Run your own evals at several effort levels on the new model and choose from those results.